**Am I remembering correctly that bunq saw new engineers ramp up 60% faster with Claude Code?**

You have the figure right, though it measures a reduction in time. According to Anthropic's bunq customer story, new developers at bunq using Claude Code contributed meaningful code in 16 hours instead of 40, which is a 60% reduction. The number applies to new developers and to the time it takes them to contribute meaningful code. The story presents it as evidence that Claude's impact at the European neobank reached beyond user support, and says the reduction speeds up product delivery across the organization.